**PostgreSQL for Claude apps gateway**

Claude apps gateway, the self-hosted gateway for Claude Code, needs PostgreSQL 11 or later. The database backs the device sign-in flow and the rate-limit counters. A managed PostgreSQL service works, including its smallest tier, and TLS through `?sslmode=verify-full` on the connection URL is recommended. One version condition applies to older databases: PostgreSQL 11, 12 and 13 require Claude Code v2.1.290 or later on the gateway server.